# Case study: the bucket that couldn't be reused

An infrastructure lead, Priyanka, wanted customer-owned storage for Enterprise Frontier Safeguards (EFS, in beta), so that Sealed Safety Data would sit in her company's AWS account. Her first idea was to point the Claude Console at an S3 bucket that the company already had.

The **Connect storage** dialog changed that plan. After she selected **Amazon S3** and clicked **Continue**, it asked for the AWS account ID and AWS region where the bucket would be created, and for a **New bucket name**. The name of a bucket that you already own must not be reused there, so she chose a new one.

At **Create in AWS** she had three options, **CloudFormation**, **Terraform** and **Your own tooling**, and took Terraform. When she reopened the dialog after running the file, she went directly to **Test setup**, since the step doesn't need repeating once its file has been run. Anthropic checked the bucket, its key and the roles for Sealed Safety Data. A failed test lists what to fix, and a bucket is selected for workspaces only after it passes.

A colleague who planned to script the next bucket asked how a rejected name would look in the Admin API. If Anthropic refuses the AWS account ID, bucket name or region, the activate request returns a 400 error that has no `error.details.error_code`. The instructions are in the error's `message`.

One question stayed open before she assigned the bucket: did the workspace need a customer-managed key, given that the bucket had its own KMS key? It isn't required for customer-owned storage. Anthropic does strongly recommend one, so she read what it adds beyond the bucket's key before deciding.